**Q: I actually want a git command to run in my main checkout, but the Claude Code session is isolated in a worktree and won't do it. How do I get it done?**

Run the command yourself in a terminal outside the session. While a Claude Code session is isolated in a worktree, its isolation checks refuse commands that would run in the main checkout (called the "shared checkout" in the messages), as well as Bash or Monitor commands that point git there. The refusal tells Claude to keep its git commands in its own worktree, so Claude is directed to run the equivalent there. For deliberate work on the main checkout, a separate terminal that you operate is the way to do it.